# How to Declare Support for the MCP Tasks Extension

The MCP Tasks extension lets a server answer a request with a task, a handle that the client polls for a deferred result. These steps follow SEP-2663 (created 2026-04-27, Final). That proposal is a historical record, and the current MCP specification holds the authoritative requirements.

**1. Use the right key.** Both sides name the extension `io.modelcontextprotocol/tasks`. Its value is an empty object, because no extension-specific settings are defined.

**2. Advertise it from the server.** The server lists the extension in its response to `server/discover`:

```jsonc
{
  "result": {
    // Other response parameters...
    "capabilities": {
      "extensions": {
        "io.modelcontextprotocol/tasks": {}
      }
    }
  }
}
```

**3. Declare it from the client on each request.** The client places the extension in its per-request capabilities, using the updated form from SEP-2575 (Make MCP Stateless):

```jsonc
{
  // Other request parameters...
  "params": {
    "_meta": {
      "io.modelcontextprotocol/clientCapabilities": {
        "extensions": {
          "io.modelcontextprotocol/tasks": {}
        }
      }
    }
  }
}
```

**4. Leave the choice to the server.** Once the extension is negotiated, the server MAY return a `CreateTaskResult` in place of a standard result such as `CallToolResult` for any supported request. It makes that choice at its own discretion, one request at a time, and it is the sole decider. The client does not signal a task preference on the request. The declaration in step 3 tells the server that the client supports tasks, and it does not mean that the client requires a `CreateTaskResult` in response.